A user with a folder of datasets might ask Claude how big the CSV files are, which `wc -l *.csv && ls -lh *.csv` answers. The same user could want `./data` backed up, a job for `tar -czf backup.tar.gz ./data`. Hunting for a string across Python sources calls for `find . -name "*.py" | xargs grep "pattern"`. Claude requests each command, and the application runs it, through the Claude API's bash tool.